# Whose permissions does a Claude Console key carry?

An API key can stand for an account, so that requests made with it have that account's permissions and last only as long as the account does. On August 27, 2026, the Claude Console added two key types built on this idea: personal keys and service account keys.

A **personal key** acts as the user who created it. Requests made with it have that user's permissions, and the key stops working when the user leaves the organization. A **service account key** acts as a service account and carries that account's permissions. It stops working when the service account is archived.

Because each key traces back to one account, organization admins gained an easier way to track usage account by account and to ensure that key usage is legitimate. The release did not remove workspace API keys, which remained supported as a legacy option.

Identity is one choice, and scope is a second. Either new key type can be scoped in one of two ways:

| Scope | Where the key works |
|---|---|
| A single workspace | That workspace |
| The organization | Admin endpoints, and any workspace where the key's account is a member and can use the API |

The second row has two conditions. Suppose a service account is a member of a staging workspace, where it can use the API, and is not a member of a production workspace. Its organization-scoped key works in staging. Production fails the membership condition, so organization scope does not extend the key there.